**Rolling up subagent tool use and run time in Claude Code**

Questions such as which subagent types make the most tool calls, or which run longest, can be answered from Claude Code's OpenTelemetry events. Each time a subagent finishes and hands its result back to the conversation that launched it, Claude Code logs a record. Token and cost totals should come from elsewhere, since that record's `total_tokens` reflects just the last request. The event to aggregate is `claude_code.subagent_completed`, identified by `event.name` `"subagent_completed"`.